Why does Claude Opus 5 still think after every thinking setting has been removed from the request? On this model, sending nothing selects the default, and the default is thinking on. The Claude API treats such a request as adaptive thinking, the mode named by `thinking: {type: "adaptive"}`. A developer who wants no thinking from Claude Opus 5 has to send `thinking: {type: "disabled"}` and keep `effort` at `high` or below, since that value fails with a 400 at `xhigh` and `max`.